**Who has to see the test cases and the rubric**

A team deciding whether to ship a prompt rewrite for its Claude app will act on eval scores only if it believes in them. That belief comes from looking at the inputs and agreeing they are the cases that matter, then looking at how outputs are graded and agreeing it measures the right thing. Dozens of realistic-seeming generated examples cannot stand in for this review. These two explicit approvals, given by whoever relies on the results, are called the sign-offs.